Two old experiments have left clutter behind at a craft brewery, where a developer is giving Claude access to batch-fermentation records. Her latest install fails, and the setup log reads `maximum of 2 non-archived certificates`.

An MCP tunnel in Claude Enterprise holds two certificate authorities (CAs) at most, so one has to go before setup can register another. She works through three steps:

1. With an Owner, she revokes a certificate that no install uses.
2. She runs setup again. If she had removed the install whose setup failed, she would add the cluster or the host again instead.
3. She tests the tunnel with a tool call.

Step 1 needs care. Once a CA is revoked, requests fail immediately on any install that still uses it, until an Owner adds it again or the team replaces it.